Some of Tiago Cohen's engineers skip permission checks altogether, and he asked how exposed an agent is to hijacking in that state. Trajectory Labs, a third party Anthropic commissioned to run prompt injection tests on the Claude Code and Codex versions publicly available as of July 17, 2026, measured it. Anthropic's latest models in Claude Code's bypassPermissions mode, with no additional safeguards, had a 0.09% average attack success rate. Anthropic points out that this is lower than the 5.83% recorded for GPT-5.6 Sol in Codex's Auto-review mode. In Codex's Full Access mode, GPT-5.6 Sol's rate was 19.03%. Results also varied by task type: rates differed between tasks where tools return text and tasks that require working a browser through screenshots, and OpenAI models showed higher attack success rates on the browser tasks.